To get planning help, a university department coordinator has been copying her Outlook appointments and a few email threads into a Claude chat by hand. Files in OneDrive and discussions in Teams never make it in, because pasting them all takes too long.

The Microsoft 365 connector replaces that copying. A connector gives Claude access to a tool she already uses, and this one covers her Outlook calendar, email, SharePoint documents, OneDrive files and Teams conversations. She finds it in the Claude app under Settings > Connectors. With it in place, she can ask Claude to look at her Outlook calendar and inbox for a given week, and Claude searches across the connected tools itself.